**Which tool names to use in path-based Claude Code permission rules**

A Claude Code permission rule that governs file paths should be written as `Edit(path)` or `Read(path)`. Three other spellings are the ones to replace:

```
Write(path)
NotebookEdit(path)
Glob(path)
```

To draw attention to them, version 2.1.210 of Claude Code (July 14, 2026) added a startup warning that appeared when rules in any of those three forms were present.